**Are Agent Skills still in beta, and only on Anthropic's own API?**

*My notes say Skills were an experimental, first-party-only thing. We're choosing a platform now and I want to check.*

Those notes need updating. Agent Skills through the API, meaning folders of instructions, scripts, and resources that extend Claude, have stable status. They are stable on four platforms:

- Claude API
- Claude Platform on AWS
- Claude Models on Google Cloud (Anthropic managed)
- Microsoft Foundry (hosted on Anthropic)

Microsoft Foundry comes with two conditions. The deployment must be hosted on Anthropic, and the skill version download endpoint, `GET /v1/skills/{skill_id}/versions/{version}/content`, is unsupported there.